Debugging a Claude-powered travel-expense agent that calls several tools, a developer wishes for one screen showing every metric per case and the tool calls behind each score.

That describes `build-report.mjs`, the full eval viewer in the Claude API skill. It offers a sortable per-case table with every metric's score and side-channel columns, click-through transcripts with rendered tool calls and attachments, per-round diffs, and trend charts.

He should not count on having it. Neither `build-report.mjs` nor its `lib/` folder is extracted with the skill, so it is usually absent. It may be run only if it sits in `shared/evals/report/` inside the extracted skill directory, never from the project. Otherwise `build-report-lite.mjs` produces the report and links each trace file for him to open.